Set to `true`, `include_inherited` switches a Claude Tag data source in Terraform from the stored settings to the settings that apply after inheritance.

```hcl
include_inherited = true
```

It is an argument of the data sources for one channel and one workspace, `anthropic_beta_claude_tag_slack_channel` and `anthropic_beta_claude_tag_slack_workspace`. The Claude Tag API that they read is in beta and is offered to Claude Enterprise organizations only.